# Code review: identifying the sender of a peer message (TypeScript Agent SDK)

In the TypeScript Agent SDK, an `origin` with `kind: "peer"` names the agent that sent a message. That agent is an in-process teammate or subagent, or a cross-session peer, meaning another of your Claude Code sessions. Cross-session peers need Claude Code v2.1.224 or later on macOS and Linux, and native Windows has its own requirement. They can run on the same machine, or on another of your machines when the message comes through Remote Control.

The submitted code labels cross-session messages:

```typescript
function label(origin: SDKMessageOrigin) {
  if (origin.kind !== "peer") return;
  return origin.from === knownAddress || origin.fromSession === knownSession
    ? "verified"
    : "unverified";
}
```

**Comment 1.** For a cross-session peer, `from` is the sender address, and the sender writes it. Any same-user process can forge it. It is also `"unknown"` for a one-way cross-machine message, because that sender has no reply address.

**Comment 2.** `fromSession` (Claude Code v2.1.216 or later) proves nothing either. The sender's host sets this host-openable session ID so that a UI can link back to the sending session. It is sender-asserted and serves only as a navigation target.

**Comment 3.** Identify the sender with `verifiedPeerPid` (Claude Code v2.1.216 or later). The kernel verifies it, and it is read from the connection to this session's cross-session messaging socket, not from the payload.

```typescript
return origin.verifiedPeerPid === undefined
  ? "unverified"
  : `process ${origin.verifiedPeerPid}`;
```

The field is absent when Claude Code can't verify the process, such as on Windows or for a message that didn't arrive through the socket, and a cross-session message without it counts as unverified. Even a present value is provenance and not an authentication token: a forwarded message shows the forwarding process instead of the author, and process IDs can be reused.